An Admin API key lets the Anthropic Terraform provider manage workspaces, workspace members, external keys, external storage, and organization webhooks. A profile (an `ant` CLI login) that has the `org:admin` scope covers the first four of those resource types as well. For the fifth, organization webhooks, the scope alone is not enough, because the profile must also be tied to the default workspace.